**Q: I heard the Design type has a "never emoji" rule, so handouts from the `k12-lesson-plan-creation` skill must be emoji-free and fairly plain. Correct?**

No. The skill's `rendering/claude-artifact.md`, in anthropics/k12-teacher-skills, welcomes color, illustration, picture cues and emoji on classroom handouts. It explains that the Design type's "never emoji" rule is about icons in polished design work, and that picture cues on a child's page are fine and print fine. The handouts are meant to be warm, visual and instantly clear about what to do first. Claude is asked to use big, friendly type for young readers, give the rule or big idea a place of honor, and leave open room to write. When the teacher named a language, a home-language gloss goes beside key words.